Lena, a platform engineer, is planning her first Claude Code mod. It must pause an action, show a report whatever the terminal size, and inspect files without letting odd filenames execute anything. She wants existing code that handles all three.

Blast Radius, in the `anthropics/claude-code-playground` repository, demonstrates these three patterns:

1. It holds a `tool.call` until the user answers, and on refusal returns `{ deny }` with a reason that Claude can act on.
2. It draws the same report in a `Pane`, or in the `AbovePrompt` band above the prompt when the terminal is too narrow for a pane.
3. It measures with `$.process.run`, passing paths as arguments so that nothing in them runs as shell.

The mod applies them to risky shell commands such as `rm -rf`, showing what each would change before the user picks Proceed or Cancel.